# Troubleshooting: getting a tool runner started in C# and Go

These entries cover setup mistakes with the tool runner, the beta helper in the Claude SDKs that executes tools when Claude calls them.

**C#: unsure which namespace a type comes from.**
Match Anthropic's example header. It imports four namespaces and sets three aliases, and `Model` is the one alias outside the beta messages namespace.

```csharp
using System.Text.Json;
using Anthropic;
using Anthropic.Helpers.Beta;
using Anthropic.Models.Beta.Messages;
using MessageCreateParams = Anthropic.Models.Beta.Messages.MessageCreateParams;
using InputSchema = Anthropic.Models.Beta.Messages.InputSchema;
using Model = Anthropic.Models.Messages.Model;
```

**C#: the tools are in the wrong position.**
The list of tools follows the message parameters as argument two. Consume the result with `await foreach (var message in runner)`.

```csharp
var runner = client.Beta.Messages.ToolRunner(
    new MessageCreateParams
    {
        Model = Model.ClaudeOpus5_6,
        MaxTokens = 1024,
        Messages = [new BetaUserMessageParam { Content = "What's 15 + 27?" }],
    },
    [getWeatherTool, calculateSumTool]
);
```

**Go: the arguments follow the C# order.**
Go reverses it. `client.Beta.Messages.NewToolRunner` wants the `[]anthropic.BetaTool` slice first, then an `anthropic.BetaToolRunnerParams` whose `BetaMessageNewParams` field holds `Model`, `MaxTokens` and `Messages`.

**Go: the tool is assigned to a single variable.**
`toolrunner.NewBetaToolFromJSONSchema(name, description, handler)`, from `github.com/anthropics/anthropic-sdk-go/v2/toolrunner`, returns an error alongside the tool. Capture both values and test the error.

**Go: the handler returns a bare string.**
A handler accepts a `context.Context` and your input struct, and it returns a content union plus an error:

```go
func(ctx context.Context, input GetWeatherInput) (anthropic.BetaToolResultBlockParamContentUnion, error) {
	return anthropic.BetaToolResultBlockParamContentUnion{
		OfText: &anthropic.BetaTextBlockParam{Text: "20°C, Sunny"},
	}, nil
}
```

**Go: the loop ignores failures.**
Each pass of `for message, err := range runner.All(ctx)` yields an `err`. Inspect it before touching `message`.